# Saved portfolios in the `/pre-meeting` skill

Claude for Financial Advisors is Anthropic's plugin of advisor workflows for Claude Cowork. Its `/pre-meeting` skill prepares a client review document, and one of its inputs is a portfolio analytics platform such as BlackRock Advisor Center. The platform's risk and stress-test analytics read a saved portfolio, so the skill sometimes has to build one from the household's holdings.

A new portfolio is created as a saved household under a fixed naming pattern:

```
"{Household Name} — Pre-Meeting {YYYY-MM-DD}"
```

Each part has a job. The household name is how the advisor locates it later, the skill name records what produced it, and the date fixes it as the record of that particular prep. The skill tells Claude never to write over an earlier one.

The rule against overwriting follows from what the saved portfolio is for: it is the ground truth that the prep's figures were computed against. The skill notes that the analytics platform is not a system of record and that its portfolios are point-in-time artifacts by design. A library that gains one portfolio per prep is therefore working as intended and needs no tidying.

Two preps on one day would produce the same name. According to the skill, names must be unique across the advisor's saved portfolios and households, and they are compared after trimming and with case respected. The second run adds a short distinguishing suffix and leaves the first in place.

The skill also builds from scratch instead of cloning the previous prep. A clone would carry account structure forward, but today's holdings are re-keyed and every position is resolved again regardless. Cloning takes a clone, a rename and an update, while a create takes one call. The clone tools also generate their own names, so applying the dated name would be a second write in any case.